Custom content can be sent into a Zoom meeting as a screen share from a Windows app by giving the SDK a class that knows when to start and stop sending. In the Zoom plugin's Meeting SDK example, `onShareSendStarted(IZoomSDKShareSender* pSender)` stores the sender and starts a detached thread, while `onShareSendStopped()` clears the sender to `nullptr` so the `while (share_sender_)` loop finishes. The class derives from `IZoomSDKShareSource`.

```cpp
#include <rawdata/rawdata_share_source_helper_interface.h>

class ZoomSDKShareSource : public IZoomSDKShareSource {
private:
    IZoomSDKShareSender* share_sender_ = nullptr;
    // ...
};
```